A language-tutoring app offers a free trial lesson at its own expense, while subscribing schools pay for their own Claude usage. The product manager asks whether locking school billing to each school's credential will break trials or the onboarding script, and whether the change is permanent.

Neither worry applies. In Linked billing (Claude Platform OAuth, in beta), the lock is **Disable operator-only tokenless authentication**. It stops the operator service account from billing a linked customer without that customer's access token. The service account can still manage user profiles, so onboarding continues. It can also still send the requests that the operator pays for, which covers the trial lessons.

To reverse the change, the team turns the same setting off on the app's **Client authentication** tab in the Claude Console. The default, operator-only authentication, then returns.